Game developer Jonas is about to assign three AI agents to a new inventory system: one to plan it, one to build it, one to test it. A colleague asks him to check first where splitting tends to go badly.

Anthropic's article "Building multi-agent systems: When and how to use them" lists three problematic boundaries for dividing work between agents. Sequential phases of the same work come first: planning, implementation and testing of one feature share too much context. Tightly coupled components that require constant back-and-forth belong in the same agent. Work requiring shared state, where agents would frequently need to synchronize their understanding, should also remain together.

Jonas's plan matches the first case exactly, so he gives planning, building and testing of the inventory feature to a single agent.